**Handing a Fable 5.2 or Mythos 5.2 history to an older model**

An evaluation script might send the same saved history to several Claude models. If the history holds thinking from Claude Mythos 5.2 or Claude Fable 5.2, every model released before them receives it with those blocks dropped by the Claude API, since none of them can read that thinking. The opposite case is harmless to prompt caching: when a model gets thinking that it is able to read, exactly as it was produced, the cache holds. Both outcomes turn on thinking block readability and on unchanged passback.